Claude Code Projects suits a build or migration bigger than one session, for example "Build what `docs/spec.md` describes" or "Move the app off the deprecated ORM." The work splits into threads that each take a part. Decisions you ask Claude to remember early on reach the later cloud threads, and spec changes and bugs found during the build go into the same conversation. The feature is in public beta on Pro, Max, Ultra, Team, and Enterprise plans.